Two teams on Claude in Microsoft Foundry can want the same thing, requests attributed to end customers through user profile IDs, and still start differently. One team can follow the documented setup for creating profiles, linking, and sending IDs. The other has to reach out to its Anthropic account team before a single ID goes out. Deployment hosting is what separates them: the first deployment is hosted on Anthropic, and the second is hosted on Azure.